The agenda of "Claude in Microsoft Foundry: control the cost, prove the value," a webinar Anthropic listed for November 12, 2026, included two linked items on governing Claude use. One was how far an organization's existing Azure controls go for access, usage limits, and visibility. The other was where the Claude apps Gateway, which adds per-user identity, dollar caps, and team attribution for developer tools, fits alongside those controls.